The word "delete" in a role's permissions worries a developer at a farm-equipment dealer, where a Claude-based parts finder is about to be linked to the dealer's bucket. He wants to know whether Anthropic's upkeep jobs can permanently wipe files.

The role is `maintenance`, defined in the Terraform file for a customer-held Amazon S3 bucket under Enterprise Frontier Safeguards (EFS). Its policy, `anthropic-maintenance`, can get, put and soft-delete (`s3:DeleteObject`) objects under `slab/`, `media/`, `slab-manifest/` and their `safeguards-data/` counterparts. It never removes an object version.

The policy also allows `s3:GetObject` on inventory reports under `inventory/` and `safeguards-data/inventory/`, `s3:ListBucket` restricted to the retention and inventory prefixes, and reads of the bucket configuration. One grant, `s3:ListBucketMultipartUploads`, was not used by Anthropic when the file was written. It is included so that a later use needs no update, and he should leave it in place.